**The outcome kickoff in the Research Desk workshop**

Filing analysts in Anthropic's Research Desk workshop (anthropics/cwc-workshops), which read SEC filings one ticker at a time, are graded by an outcome rubric. The outcome kickoff, done with `user.define_outcome`, is among the parts participants write themselves. It carries the number 6 in the workshop's `TODO(workshop-N)` stubs, and the completed version in the solutions folder is this file:

```
src/lib/sessions.ts
```